# Reading a Diff: How a Claude Ticket Classifier Becomes Measurable

Anthropic's Python example for routing support tickets with Claude exists in a deployed form and an evaluation form. Both ask Claude for a one-sentence summary and an intent, the category label that decides where a ticket goes. This diff shows each changed line, and `[…]` marks unchanged code.

```diff
-def classify_support_request(ticket_contents):
+def classify_support_request(ticket_contents, actual_intent):
     […]
         messages=[{"role": "user", "content": classification_prompt}],
-        stream=False,
     )
+    usage = message.usage
     if message.stop_reason == "refusal":
-        raise RuntimeError("Claude declined to classify this ticket.")
+        return "", "", False, usage
     […]
-    return summary, intent
+    correct = actual_intent.strip() == intent.strip()
+    return summary, intent, correct, usage
```

**Signature.** The new parameter, `actual_intent`, is the known label supplied by each test case. The return value grows from two items to four.

**Streaming.** The evaluation call drops the `stream` argument that the deployed call sets to `False`. Neither form streams, since the code parses Claude's entire response in one pass.

**Usage.** `message.usage` carries the statistics on how many input and output tokens the call consumed. Cost per classification is calculated from those counts. The assignment sits above the refusal check, so the value is available on both return paths.

**Refusals.** Raising an exception would end a test run at the first declined ticket. The evaluation form instead reports blank text for the summary and intent, marks the prediction wrong with `False`, and lets the run move to the next case. It hands back `usage` as well, because some refusals are billed.

**Correctness.** Both labels lose their leading and trailing whitespace and are then compared for equality. Only the intent is graded, and the summary plays no part in `correct`.